`it contains the protected checkout` in a Claude Code worktree refusal means the refused directory is a parent of your main checkout, such as your home directory. Don't delete that directory. Change the worktree path so the worktree, an isolated working directory for a session or subagent, no longer contains the checkout. The path to change may be the one returned by your `WorktreeCreate` hook, which supplies custom worktree creation, or the target of `EnterWorktree`, the tool Claude uses to create a worktree during a session.